When an inventory task involves "forecast", "how much will we sell", "next month", promos or seasonal SKUs, the agent in Anthropic's StockPilot workshop has to estimate demand for a product and decide whether to do the arithmetic itself or delegate it to a subagent. Those five triggers come from the description of the skill that covers both questions, named `forecasting`. It was written for Workshop W5 at Code with Claude 2026, and its file is `agent-decomposition/.claude/skills/forecasting/SKILL.md` in the anthropics/cwc-workshops repository on GitHub.